The three-dot menu of an MCP tunnel in Claude Enterprise holds the **Archive** action, which an Owner uses on a replaced tunnel marked "This is a beta tunnel". The Owner opens the tunnel that has the old domain and selects it there. Archiving is permanent. Nothing has to be revoked in advance, because a tunnel of this kind has neither connect tokens nor setup tokens.